**Why counting only the latest request understates a thread**

The body of a continue request on the Claude Messages API holds just the newest messages, with no `system` and no `tools`, so its size says little about the whole conversation. An accurate figure comes from counting every message so far together with `system` and `tools`. That is the prescribed approach for message threads (beta, `message-threads-2026-08-12`), because threads don't support token counting.